**We'd like Gamma to fit into how we already work. I gather there's both an API route and a way to use it from inside Claude. Have I got that right?**

You have. Gamma's Claude Marketplace listing names two ways to put the visual communication platform into a workflow. The first is the Gamma API, which lets you generate content programmatically, meaning from your own code. The second is the Gamma connector, which lets you create content directly from Claude. The listing sums up the benefit as being able to "research, analyze, and design without switching tools." Developers automating content generation would look at the Gamma API, while people who already do their work in Claude conversations would look at the connector.